**Elicit plugin for Claude: which tools does it expose?**

There are five, as shown on Elicit's Claude marketplace listing:

```
search_papers
search_trials
create_report
list_reports
get_report
```

Two of the names begin with `search`: `search_papers` and `search_trials`. The other three refer to reports: `create_report`, `list_reports` and `get_report`. A report in Elicit is a structured document that extracts and synthesizes data across papers. The tool names line up with what the listing says the plugin does, which is to search for relevant literature with natural language queries, create structured reports, and retrieve detailed report results, all programmatically.